**My subagent's definition says `color: blue`, but that blue is unreadable in my terminal. Can I change the shade in Claude Code without editing the subagent?**

Yes, through a custom theme. Claude Code displays every subagent and parallel task in one of eight named colors so that you can tell them apart in the transcript. Each name maps to a token of the form `<color>_FOR_SUBAGENTS_ONLY`, where `<color>` is `red`, `blue`, `green`, `yellow`, `purple`, `orange`, `pink` or `cyan`. A subagent defined with `color: blue` is drawn with the value of `blue_FOR_SUBAGENTS_ONLY`, so override that token in your file in `~/.claude/themes/`:

```json
{
  "base": "dark",
  "overrides": {
    "blue_FOR_SUBAGENTS_ONLY": "#60a5fa"
  }
}
```

This redefines the named color itself, so other subagents shown in blue change too.